TAMKO Building Products turned its Six Sigma black belts into AI and Six Sigma leads. Six Sigma is a quality method that, as CEO David Humphreys describes it, treats variation as the enemy in manufacturing and data as the way to fight it. Humphreys said the black belts, mostly quantitative people, were the best equipped to drive AI adoption. Alongside them, TAMKO's AI Operations Task Force works with engineers and operators plant by plant.